**Q: What does the "DevExpress Report Designer Expert" do?**

DevExpress Report Designer Expert is the agent included in the Dx Reporting plugin in the Claude marketplace. Its listing calls it an expert agent for creating and modifying DevExpress `XtraReport` layouts in Visual Studio and JetBrains Rider. It works with two things: `.Designer.cs` files and the Report Designer surface. It is the only agent in the plugin, and it is separate from the six skills, although one of those skills, `devexpress-visual-studio-rider-report-design`, deals with layout code in the same two development environments.